A developer building a bookkeeping assistant planned to maintain her own container image with interpreters, a PDF toolkit and a database, just so her agent would have somewhere to run scripts against uploaded ledgers. With Claude Managed Agents, which is in beta, a `cloud` environment removes that chore. Its cloud sandboxes are isolated Linux containers on Anthropic-managed infrastructure, and they arrive with programming languages, databases and utilities already in place. The agent can use them immediately, with no installation step.

One boundary affects her planning. The pre-installed toolset describes `cloud` environments only. If she later moves to a self-hosted sandbox, it runs on her own infrastructure and contains whatever her worker provides, so she cannot assume that the cloud sandbox's tools will be there.